**Troubleshooting: EFS covers requests that you didn't intend it to cover**

*Symptom.* Your organization set up Enterprise Frontier Safeguards (EFS) on Claude Platform in order to use Claude Fable 5.2 with Zero Data Retention. A second application shares the workspace and calls a model that doesn't require data retention. Its Messages API requests turn out to be under EFS as well.

*Cause.* This is the intended behavior of EFS, which is in beta. From the moment it takes effect for a workspace, it governs each request in that workspace, whatever the model. Models without a data retention requirement are included.

*Check.* Look at the credential that the second application sends. Claude Platform assigns a request to a workspace by the Developer API key or the workspace ID that accompanies it. If the application uses the EFS workspace's key or ID, its requests belong to that workspace.

*Fix.* Move the second application to another workspace. You can use an existing workspace that isn't configured for EFS, or create a new one. Creating a workspace doesn't disturb the ones you have: they remain unchanged, along with their Developer API keys. Then update the application to send the key or workspace ID of its new home.

*What won't help.* Switching the application to a different model while keeping the same key leaves it under EFS, because coverage follows the workspace.

*Cost note.* Anthropic doesn't charge for EFS, and EFS leaves API pricing and rate limits unchanged. Storage reads, writes and data egress are billed by your cloud provider.